**Where data can still leave when tools are divided**

Search queries go to a search provider, and page requests go to the sites being fetched, so an agent with web access can pass along some of what it has read. That stays true when Claude Managed Agents (beta) tools are divided among three agents. One gets no built-in tools. One gets the tools for writing files, running commands, or changing records, without web tools. One gets just `web_fetch` and `web_search`, both restricted by `allowed_domains`. These are the lead, the writer, and the fetcher, and the outbound route belongs to the fetcher.